**Advice column: "My writers never want to start a new chat"**

*Our novel-drafting app runs on Claude Opus 5.6 through the Python SDK. Authors keep one conversation open for weeks, and the history keeps growing. What should we use?*

Your app matches one of the two cases threshold compaction is ideal for: multi-turn chats where people stay in one conversation for a long period. (The other is task-oriented work whose follow-up steps, often tool use, might exceed the context window.) Compaction summarizes older context, which extends the effective context length. It also pays off apart from the limit, since response quality degrades as a conversation grows and a concise summary keeps the active context small.

You have two supported kinds to choose from. If you want to decide yourself when the summary is written, perhaps at the end of a chapter, that is on-demand compaction. If you would rather have the API write it automatically once a token threshold is reached, use threshold compaction:

```python
response = client.beta.messages.create(
    betas=["compact-2026-01-12"],
    model="claude-opus-5-6",
    max_tokens=16000,
    messages=messages,
    context_management={"edits": [{"type": "compact_20260112"}]},
)
```

The call goes through `client.beta` because threshold compaction is in beta. That status is the same on every platform offering it: the Claude API, Microsoft Foundry, Claude Platform on AWS, Amazon Bedrock and its bedrock-runtime variant, and Claude Models on Google Cloud in both the Anthropic managed and Google managed forms.